In a podcast-recording app, several guests often talk at once, and the developer needs each person's unfinished caption to update without overwriting anyone else's. The `TranscriptionManager` example class in the Zoom plugin's live transcription guide for the Zoom Video SDK for Web handles this with a Map of interim captions. Its key combines the speaker's ID with the `source` field ('caption' or 'translation'):

```javascript
const key = `${userId}-${source}`;
```

Each interim result overwrites the entry at that key. When `done` is true, the class deletes the key and pushes the text onto its list of final transcriptions. The `onTranscriptionUpdate` callback then receives finals first and current interims after:

```javascript
getAllTranscriptions() {
  const interim = Array.from(this.interimMap.values());
  return [...this.transcriptions, ...interim];
}
```

Each speaker thus has one interim entry per source.